# Review Comments on a Plan to Port an MCP Server from TypeScript to Go

The plan under review moves a Model Context Protocol (MCP) server from the official TypeScript SDK to the official Go SDK. Four statements in it drew comments.

**Plan: "We will keep the structure of the TypeScript code and translate it line by line."**
Please reconsider. Each official MCP SDK follows the idioms and best practices of the language it is written for. Start from the Go SDK's own documentation and examples, and shape the server around those.

**Plan: "The Go SDK is official, so it supports the same protocol revision as our TypeScript server."**
This does not follow. A revision is a version of the protocol, and the official SDKs take up new revisions on independent schedules. Check the Go SDK's documentation for the revisions it supports and record the answer in the plan.

**Plan: "Leaving TypeScript means giving up type safety."**
This risk can be removed from the list. Protocol compliance with type safety is supported by all of the official MCP SDKs, Go included.

**Plan: "An SDK's tier shows how popular its language is."**
The tiers classify the official SDKs by feature completeness, protocol support, and maintenance commitment. Popularity is not among those three criteria. Please correct the sentence and point readers to the MCP SDK Tiering System page for the meaning of each tier.

The port can go ahead once the supported revision has been confirmed and the other three statements have been fixed.